Autocomplete offers nothing when the developer of a fitness coaching chat types the start of a constructor for Claude's reply. His Go service calls `client.Beta.Messages.New` with compaction, the beta feature enabled by `compact-2026-01-12`, and he needs the answer back in the history before the next workout question arrives. He considers copying the text out and assembling the assistant turn himself.

The constructor he expected, `NewBetaAssistantMessage`, does not exist in the Anthropic Go SDK. The response converts itself instead: `.ToParam()` turns the result of a beta Claude API call into a value that can be appended to `Messages` on `anthropic.BetaMessageNewParams`.

```go
resp, err := client.Beta.Messages.New(ctx, params)
if err != nil {
    log.Fatal(err)
}
params.Messages = append(params.Messages, resp.ToParam())
```

That one `append` completes the round trip, and the updated `params` is ready for the next user message.